# Questions about summaries and saved instructions in Claude Code

**I stepped away, and my conversation had been summarized when I returned. Why?**
Claude Code compacts, meaning it replaces the conversation with a structured summary, when context approaches the auto-compact window. It can also compact a conversation that has been left idle. That second behavior is called idle compaction.

**Is compaction all or nothing?**
No. Claude Code can summarize only a portion of the conversation. Run `/rewind` and select a message. Two choices apply: **Summarize from here** and **Summarize up to here**. The selected message marks the boundary of the part to be compacted.

**An instruction matters for the entire project. Where should it live?**
Conversation history gets summarized, while the project-root CLAUDE.md and auto memory are reloaded from disk after compaction. Run `/memory` to open the CLAUDE.md and auto memory files and edit them. Path-scoped rules and nested CLAUDE.md files behave differently: they load into the conversation history on demand, so compaction can summarize them away. To keep such a rule, move it to the project-root CLAUDE.md, or place it in the project-root `.claude/rules/` without `paths:` frontmatter.

**How do `/rewind` and `/memory` differ for this purpose?**
The summarize options in `/rewind` shrink a part of the current conversation. The `/memory` command gives you the instruction and memory files that load into context before you type anything.